**I've integrated plenty of LLM APIs and I'd rather control the tool-calling loop myself. Is the Claude Agent SDK still the way to reach the Claude API, or is there something lower-level?**

Go with the Claude Client SDK. It gives your code direct access to the Claude API and works in any of the client SDK languages, whereas the Claude Agent SDK is limited to Python and TypeScript. The tool loop is where they differ most. The Agent SDK brings Claude Code's agent loop with it, while the Client SDK leaves that loop to you. You have two options there: write the tool loop by hand, or let the Client SDK's tool runner drive it for you. Keep in mind that the tool runner is a beta feature.